# Questions and Answers: What Claude Does Through the Perspective AI Connector

Perspective AI is a service for AI-moderated customer interviews, and its connector in the Claude marketplace gives Claude a set of tools, which are named operations it can call.

**What can Claude look at during a live study?**
While a study runs, Claude can check completion and trust scores and pull individual transcripts. Searching across every conversation and running aggregate analysis are also possible, and the listing says that nothing has to be exported.

**Is the connector read-only?**
No. The listing states that Claude can create invite links for participants, overwrite a study's settings, and permanently delete automations. Through automations that you set up, it can also send results to Slack, HubSpot, Gmail or a webhook.

**Which tools start with `perspective_`?**
Nine are listed. Six begin with `perspective_get`: `perspective_get` itself, `perspective_get_stats`, `perspective_get_conversation`, `perspective_get_conversations`, `perspective_get_embed_options` and `perspective_get_preview_link`. The other three are `perspective_create`, `perspective_import_conversation` and `perspective_await_job`.

**Which tools are named for participants?**
There are two, `participant_invite` and `participant_search`.

**Are there tools named for templates, campaigns, integrations or onboarding?**
Yes. The listing includes `agent_template_get` and `agent_template_search`, along with `campaign_get`, `integration_manage` and `onboarding_start`.